Splitting one company's traffic in two becomes necessary when the company both uses a platform's Claude API product internally and serves Claude onward to its own customers. Even with Anthropic's approval for zero data retention (ZDR), this end customer gets ZDR for its internal use alone. The platform leaves the requests that aren't internal where retention is 30 days, and routes the internal ones through the workspace with ZDR.